**Which Claude plugin has custom CSS and brand tools for forms**

Custom CSS appears in two tool names of one form-building plugin in the Claude marketplace: `inspect_custom_css` and `update_custom_css`. The same tool list holds `extract_brand`, named for branding, `set_column_layout`, named for column layout, and `apply_logic`, named for logic. These five tools come with Tally, the plugin that carries the tagline "Create beautiful forms".